Prompt caching on Claude Platform reuses a cached prompt prefix from a recent request, which reduces processing time and cost. The default cache lifetime is 5 minutes, and each use of the cached content refreshes it at no extra cost. A 1-hour lifetime is also available, with a higher cache write price than the 5-minute default.